**How many applies to give a federated service account a new name?**

*Naming convention changed. One service account is the target of a federation rule. How do I rename it in Terraform, and why is it more than one step?*

It takes three applies, because the Anthropic Terraform provider replaces a service account when its name changes. Start by adding this to the service account:

```hcl
lifecycle { create_before_destroy = true }
```

With that setting, Terraform creates the new account and updates the federation rule before it archives the old account. Then proceed in order:

1. Turn off deletion protection on the service account, and apply only that change.
2. Change the name, and apply.
3. Set `deletion_protection = true` again, and apply.